Grouping Claude models into families for a dropdown menu, a freelance developer starts writing code that searches each model's identifier for words such as "opus". The Anthropic Terraform provider's `anthropic_models` data source offers a dedicated attribute instead, and its documentation says not to infer a line from the `id`.

Each item has `line`, a String naming the model line that the model belongs to. The available values are "haiku", "sonnet", "opus", "fable" and "mythos". For example, both Claude Opus 4.5 and Claude Opus 4.6 have the line `opus`.

Her menu has two more cases to handle. `line` is `null` when a model belongs to no line, so some entries may have no family. More lines may also be added, so the five current values are not a fixed set.